**Q: I manage two Claude Console organizations and can't remember which one this `sk-ant-admin...` key belongs to. Quick Python check, without pasting the key into a file?**

A key with that prefix is a Console Admin API key. Put it in the `ANTHROPIC_API_KEY` environment variable, and the Python SDK's default client reads it from there, so the key never appears in code:

```python
import anthropic

client = anthropic.Anthropic()

organization = client.organization.retrieve()

print(f"id: {organization.id}")
print(f"name: {organization.name}")
```

`client.organization.retrieve()` calls the Admin API's `/v1/organizations/me` endpoint, which returns the organization that your credential belongs to, including its `id` and `name`. If `ANTHROPIC_AUTH_TOKEN` happens to be set as well, the SDK still sends the API key, so the printed name is the key's organization.